**Why a member's Claude Academy course may be missing from the list**

A member may have enrolled in a Claude Academy course and still not show up in an organization's enrollment data. The organization that the member was signed in to when they enrolled is usually the one that the enrollment counts toward, so an enrollment made under another sign-in may not appear. Former members are left out as well. Both limits come from the Claude API's List Academy Enrollments endpoint, `GET /v1/organizations/academy/enrollments`, which returns only current members' enrollments that count toward the organization. Access requires Claude Enterprise, no HIPAA readiness, and an Admin API key scoped `read:academy`.